**Q: Manual setup commands for the Chat SDK × Claude Managed Agents quickstart?**

Run these four in `managed-agents/chat-sdk` of anthropics/claude-quickstarts:

```bash
npm install
cp .env.example .env
npm run setup
npm run dev
```

After copying the env file, add `ANTHROPIC_API_KEY` to `.env`, or skip that if you have run `ant auth login`. The `npm run setup` step is done one time only. It creates the agent and its environment and prints their IDs, which you paste into `.env`. With `npm run dev` running, open http://localhost:3000 and ask the research analyst for a brief on any topic.